Before running a session for her colleagues, a developer advocate named Hana wants to know how Claude Code can get obscure settings right without seeing the answers, and how much code each step touches.

In the "Ship Your First Managed Agent" workshop on Claude Managed Agents (anthropics/cwc-workshops), `agent.py` holds stub functions that `raise NotImplementedError`, grouped into four parts. The workshop's CLAUDE.md has Claude Code begin each part by reading that part's stub comments. They give the exact call shapes and the values that cannot be looked up: model constants, mount paths and the beta header. Claude Code is to use them as written.

It then implements only that part's functions, plus small additions that the comments name in earlier functions: the roster in `setup_agent()`, the memory resources in `start_session()` and the second skill. Hana can expect a later part to change those earlier functions slightly.